`if (!f.downloadable) continue;` is the opening line of a TypeScript loop that downloads a session's files in Claude Managed Agents (beta). It skips entries that are not downloadable. The check exists because `files.data`, from a `client.beta.files.list` call scoped to a session, mixes the agent's output files with the input files mounted into that session.

```typescript
const files = await client.beta.files.list({
  scope_id: session.id,
  betas: ["managed-agents-2026-04-01"],
});
for (const f of files.data) {
  if (!f.downloadable) continue; // mounted files are listed too
  const resp = await client.beta.files.download(f.id);
}
```